**What goes inside the `sampling` object when an MCP client supports more than the basics?**

For Model Context Protocol (MCP) Sampling, in which servers request language model generations through the client, there are two further declarations, both placed in `_meta.io.modelcontextprotocol/clientCapabilities` on each request. Tool use support:

```json
{"_meta": {"io.modelcontextprotocol/clientCapabilities": {"sampling": {"tools": {}}}}}
```

Context inclusion support, which is deprecated:

```json
{"_meta": {"io.modelcontextprotocol/clientCapabilities": {"sampling": {"context": {}}}}}
```

These are the `sampling.tools` and `sampling.context` capabilities. Without the first, servers MUST NOT send tool-enabled sampling requests. Without the second, servers SHOULD NOT use the `includeContext` values `"thisServer"` or `"allServers"`. Sampling as a whole is deprecated as of protocol version `2026-07-28`.